A brand copywriter once gave a company's returns helper a cheerful character and a catchphrase. Now the team is merging its helpers into one agent, and he asks what happens to those voices.

In the support-desk example of Anthropic's single-agent-loop-kit repository, the single loop plan ("as-tool" run, audited 2026-10-09) drops them, because the main prompt owns the voice. That covers "Remy, the cheerful Returns Concierge" with the "Greetings, valued customer!" opener, which never reached customers because the router rewrites every reply. It also covers "ACCOUNT AGENT." and the "You are the X specialist" openers in orders, shipping and diagnostics.

Instructions about other agents go away with the agents. These include the router's specialist list, its stitching instruction, and its rule "You MUST NEVER answer a customer question yourself.", which the plan says goes with the first fold of a subagent into the main agent.